**Certificate settings that do nothing in the cloud**

Victor is a network engineer whose company repositories set proxy and certificate variables for Claude Code in the `env` block of `.claude/settings.json`. A developer asked him why `NODE_EXTRA_CA_CERTS` seemed to have no effect in a cloud session started from the browser.

That session ran in an Anthropic-hosted environment, where the behavior is intended. The hosting environment manages the session's API connection, so Claude Code ignores proxy and TLS variables in a repository's `.claude/settings.json` `env` block. The ignored keys include `NODE_EXTRA_CA_CERTS` and the mTLS client certificate variables.

Victor tells the developer that editing these values in the repo won't alter how an Anthropic-hosted cloud session connects to the API. The settings file arrives with the clone, but these particular keys aren't applied.